Marta lives in Lisbon and has promised her sister a week in Britain for her fortieth birthday. She knows they want a small rented house and not a hotel, but she has no idea where to begin looking. She already uses Claude and wonders whether it can be set up to help with this kind of search.

The Claude marketplace lists a plugin for that purpose called Cottages. A plugin is an add-on that can be added to Claude, and this one is described with the line "Discover UK holiday cottages". Marta can find it at claude.com/marketplace/plugins/cottages, where the page has an "Add to Claude" button that opens in a new tab. Its subject is holiday cottages in the United Kingdom, which matches the trip she has in mind.